**Three widths of error match in the Rust SDK**

How much of the Claude API's error space an arm captures in Rust depends on its guard. Accepting any error response takes no guard at all:

```rust
CallError::Api(error)
```

Limiting the arm to the 4xx statuses takes a range check:

```rust
CallError::Api(error) if error.is_client_error()
```

Picking out a single status, here 429, takes a comparison of `kind()` with an `ApiErrorKind` variant:

```rust
CallError::Api(error) if error.kind() == ApiErrorKind::RateLimit
```

A 429 satisfies all three patterns, so within one `match` they appear in the reverse of the order shown here.